# Five Mistaken Beliefs About `user_profile_id` in Transparency Log Leaves

`user_profile_id` is the ID of the user profile under which accessed or preserved data was created. In the Access Transparency transparency log (beta), it is the one optional field of leaf version `0x02`, which otherwise has the same 11 required fields as version `0x01`. A leaf is the log's entry for one event: a version byte plus canonical JSON.

**"If it is missing, write `null`."** An optional field is never `null` in a leaf. When the Activity Feed omits it or serves `null`, the key is left out entirely.

**"An empty string counts as missing."** Any string qualifies, so `""` enters the leaf as `""`. A value that is neither a string nor `null`, such as a number, means the served event is rejected.

**"No profile ID means version `0x01`."** The feed and the proof endpoints never state a leaf's version, and only the leaf's bytes in an entry bundle show it. An event with no optional string field is rebuilt under every version. Its `0x01` and `0x02` entries carry identical JSON, differ in the first byte and hash differently. A match between the inclusion proof and either hash verifies the event.

**"Trying every version is always safe."** Rebuild only under versions whose fields include every optional field served as a string. For an event with a string `user_profile_id`, that is `0x02` and nothing else. Falling back to `0x01` breaks the rule.

**"Optional means unprotected."** On any verifier that rebuilds a version containing the field, verification fails if the field was removed from, added to or changed in the served event. This holds whichever leaf the log contains.